# How to prepare language, view and payload before joining with ZoomMtg

These steps follow the guidance for the Zoom Meeting SDK Web Client View in the `zoom-meeting-sdk-web-client-view` skill of the partner-built Zoom plugin for Claude. Client View is the full-page meeting interface controlled through the `ZoomMtg` object.

**1. Load a language.** Language handling sits under `ZoomMtg.i18n`. The `load` call brings a language in and `reload` loads it again. `getCurrentLang()` reports the active language, and `getAll()` returns every translation.

```javascript
ZoomMtg.i18n.load('de-DE');
ZoomMtg.i18n.reload('de-DE');
ZoomMtg.i18n.getCurrentLang();
ZoomMtg.i18n.getAll();
```

**2. Choose the starting view.** Prefer `defaultView: 'speaker'` in `ZoomMtg.init()`. The exception is an app whose SharedArrayBuffer and gallery-view prerequisites are fully configured.

**3. Assemble the join payload.** Optional keys such as `userEmail`, `tk` and `zak` must not be passed with the value `undefined`. Start from a base object and add each optional key only when it holds a non-empty string.

```javascript
const joinPayload = {
  signature: signature,
  meetingNumber: meetingNumber,
  userName: userName,
  passWord: passWord,
  success: (res) => console.log('Joined meeting'),
  error: (err) => console.error('Join failed:', err)
};

if (typeof zak === 'string' && zak !== '') {
  joinPayload.zak = zak;
}

ZoomMtg.join(joinPayload);
```

Apply the same check to `userEmail`, `tk` and any other optional key.

**4. Account for rate limits.** The skill lists a limit of 10 seconds for `join()`, which matters to any code that calls it again after an error. Three other methods are limited too: `callOut()` at 10 seconds, `muteAll()` at 5 seconds and `mute()` at 1 second.